A dedicated working folder in Claude Cowork is a folder made for one piece of work. The user creates it, moves or copies in the files the job needs, and points Claude at it. The folder Claude is pointed at limits what it can read, write and (with confirmation) delete, so a purpose-built folder keeps unrelated files out of reach. Catch-all locations such as Documents, Downloads or Desktop are the ones to avoid.